People who want to hear from the teams behind Claude can replay keynotes, demos and conversations with those teams. All three kinds of material were recorded at the same event, Code w/ Claude 2026 Tokyo, and the recordings are ready to watch again.